Thirty minutes of preparation for a fifteen-minute conversation is what sales call prep can amount to, according to Anthropic. The time goes into collecting account context ahead of each call from several separate places, namely the CRM (customer relationship management system), email, recordings of calls and Slack. The figures appear in Anthropic's article "Building an AI-native revenue organization," published September 15, 2026.